**Server tool and MCP connector calls beside `wait`**

A server tool call or an MCP connector call that has no result counts as another tool call when it shares a Claude response with `wait`. In async tools on the Claude Messages API, that rules out holding the `wait` call, that is, leaving it unanswered for a while. A single message answers all calls of a response, so a hold would postpone the other tool's first result. The rule is the same one that applies when the second call goes to a custom tool.